A founder wants a short welcome animation for new users of her app, but she has never animated anything and isn't sure how to begin.

One approach comes from the intro animation that plays when someone signs up for Claude Design, Anthropic's tool for making visuals with Claude. It was made in the tool itself, though not directly. Nate Parrott, the product designer who built Claude Design, explains that he is not an animator. He therefore worked in two steps. First, he had Claude Design build him a bespoke video editor, one made for his own use. Then he used that editor to make the animation. Parrott listed it among recent examples of his work in an article dated July 24, 2026. The founder could try the same order: ask for the editing tool, then make the animation with it.